Overnight, a CI runner at a sports ticketing company stayed busy for hours. Its loop was hitting the API every second, waiting without any cutoff for a plugin build's scan to finish.

Uploads through the Claude Enterprise Plugins API never wait for the content scan; it runs in the background and the pipeline reads the version for the result:

```
GET /v1/organizations/plugins/{plugin_id}/versions/{version}
```

The loop should work like this. When `content_scan` is `null`, the version was not scanned and there is nothing to wait for. Otherwise, read the version again every 30 seconds until `content_scan.status` is something other than `processing`. Most scans complete in about 1–2 minutes, but the API sets no time limit of its own, so the job needs a deadline, such as 15 minutes, after which it stops polling.